# How to Set Up Claude Cowork and Start a First Task

Claude Cowork completes multi-step tasks across your files and connected tools. These steps take you from signing in to a first request.

**1. Sign in.** Open either the Claude desktop app or claude.ai and sign in. Check the home page for a Cowork tab and select it if it is there. If there is no such tab, start a new conversation.

**2. Launch the guided setup.** In a new conversation, type this and press enter:

```
/setup-claude
```

New users also see a **Set up Cowork** banner, which starts the same flow. The `/setup-claude` skill works anytime you want to go through setup again.

**3. Follow Claude through the conversation.** You pick your role, then install a plugin matched to it. A plugin is a bundle of skills, connectors, and slash commands for a role. You then connect the tools that plugin uses, such as Slack, Google Workspace or Microsoft 365, and whichever other systems your role lives in.

**4. Choose a task from your to-do list.** Good candidates are spread across your tools, take several steps, or need real work on your computer. Start a new task, set the working folder, and describe the result you need.

**5. Check your slash commands.** Type `/` to see the slash commands that your plugin installed.